# Code review: a setup script that installs a Claude Code plugin

The script under review installs the Claude Code plugin `deploy` from the `acme-tools` marketplace. That plugin depends on `formatter`, which is published in a second marketplace, `shared-tools`.

```shell
claude plugin install deploy@acme-tools --scope "$SCOPE"
```

**Comment 1: the dependency will be refused.** Cross-marketplace dependency resolution is off by default, so this install produces `Dependency "formatter" (required by deploy) is in marketplace "shared-tools", which is not in the allowlist`. Install the dependency explicitly, using the same `--scope` as the plugin, before the plugin install runs:

```shell
claude plugin install formatter@shared-tools --scope "$SCOPE"
claude plugin install deploy@acme-tools --scope "$SCOPE"
```

**Comment 2: don't treat the HTTPS notice as a failure.** The run log shows `SSH not configured, cloning via HTTPS`. If the command succeeded, the notice can be ignored. A failure on a private repository is different, and it calls for a git credential helper that stores a token for `https://github.com`.

**Comment 3: tell teammates about SSH errors.** Anyone who later gets an SSH error while installing or updating a plugin, such as from `/plugin`, should set `CLAUDE_CODE_PLUGIN_PREFER_HTTPS=1` in the shell that starts Claude Code. A note in the script's header would cover this.

**Comment 4: updates behave differently on some machines.** Where `CLAUDE_CODE_DISABLE_NONESSENTIAL_TRAFFIC` is set, a plugin update installs no dependencies. It prints `Dependencies are not installed while non-essential traffic is turned off.` after the `still unresolved` list. On those machines each listed dependency has to be installed from the shell with `claude plugin install <dep>@<marketplace>`.